**Claude called my tool and then nothing happened**

*First time using tools! I asked `claude-opus-5-6` whether product MUG-7 would sell out. It printed a call to my `get_record` tool and my script exited without an answer. Did something break?*

Nothing broke. When `claude-opus-5-6` needs a tool that you defined, the Claude Messages API response ends with the tool call and has no final answer yet. A program that sends a single request stops at that first call.

Your application needs a loop. It runs each call, returns the result and sends another request. Before adding the result to `messages`, add the whole response as the assistant message, so any thinking blocks go back unchanged. Repeat until `response.stop_reason` is something other than `"tool_use"`. A stock question like yours can need several rounds, such as a product lookup followed by a supplier lookup.